**Our package still supports Python 3.9. Can we move to version 1.x of the `anthropic` SDK and keep that?**

No. The `anthropic` Python SDK 1.x requires Python 3.10 or newer, so upgrading from 0.x means raising your minimum Python version. Look for a 3.9 floor in every place a project can declare or test one:

- `requires-python = ">=3.9"` in the project manifest
- the trove classifiers that list supported Python versions
- a `3.9` entry in the CI matrix
- tox or nox environments
- a `python:3.9` base image

Dropping an interpreter version is a decision for the project's owners. Put the floor bump and the CI matrix edit in their own clearly labelled change, so that nobody discovers them buried among the SDK edits.